An admin who wants to add free text to Claude's system prompt in @Claude sessions can attach it at four points. Text can go on the org-level agent, on an agent scope for a workspace, on an agent scope for a channel, or on an identity profile, where it is an instructions addendum. Sessions that fall under that agent, scope or profile get the text appended to the system prompt. The `config-guide` skill in the claude-tag-troubleshoot plugin calls this setting custom instructions.